The maintainer of a camping-gear packing assistant has collected three bug reports about its reasoning pane, which streams summaries of Claude's thinking from the Claude API with `display` set to `"summarized"`. One camper saw no reasoning, another saw it stutter, and a third waited before any appeared.

Each report describes normal behavior:

- **No reasoning:** the thinking block is optional. Claude can skip thinking, and the first block in the stream is then text.
- **Stutter:** thinking can come in large chunks with pauses in between.
- **Long wait:** on Claude Opus 5.6 and Claude Sonnet 5.6, the summary is held until the reasoning has ended.

The pane should hide itself when the first `content_block_start` event announces a `text` block, and it should tolerate gaps between `thinking_delta` events. For the wait on those two models, thinking titles can show status.